**Denials that auto mode leaves uncounted**

When earlier conversation content trips an API safety check and the classifier request is blocked, Claude Code still denies the action. It treats the event differently from a genuine classifier block, though: Claude is told to continue with other tasks rather than retry, and the denial adds nothing toward auto mode's pause thresholds. This distinction arrived in v2.1.225. In older versions, such refusals carried the rejection message of a real classifier block and were included in the pause-threshold count.